**Hi! Totally new here. My manager asked me to get hold of the self-hosted Claude Managed Agents software, and I have no idea who to ask.**

Contact your Anthropic account team, which handles requests for access to the download. Before you do, check whether you belong to a Claude Console organization that already has access. In that case, sign in to the Claude Console at https://platform.claude.com and switch to that organization. Self-hosted Claude Managed Agents is the option in which you host both the service and the sandboxes on your own infrastructure, in a cloud account or an on-premise data center. You don't need to use the hosted service first.